A twelve-person accounting firm on a Team plan limits staff to a short list of Claude models. Wen, the office manager, sees the other models greyed out in Cowork and asks whether that is a real barrier or only a visual hint.

The answer depends on where the session runs. Cowork is the agentic-work tab in the Claude Desktop app, and on Team plans claude.ai applies a non-empty `availableModels` list from server-managed settings (those in the admin console) to it. Cowork's picker normally hides or greys out models outside the list, wherever the session runs.

For remote Cowork sessions, the server also checks the model that a user picks and rejects one outside the list. For sessions on the user's own machine, the list isn't enforced beyond the picker. Wen can treat the restriction as server-checked for remote sessions only.